**If the agentpolicy account in openshell-policy gets compromised, the signed ceiling means the damage is small, right?**

No, the damage can be broad. The threat model of openshell-policy in anthropics/claude-quickstarts promises one thing here: a compromised agentpolicy account cannot widen a ceiling, the most access a kind of agent may ever have. With `protect_signers`, the account can neither sign nor replace the signers file. Everything else is open to it. Because it holds the gateway certificate, it can approve any rule on any sandbox until that sandbox's next `verify-sandbox`. It also writes the ledger, the environment map and `policy.yaml`.